**Matching a Zoom OAuth failure to its error name**

If a user refuses to grant a Zoom app permission, the app should deal with it gracefully in the UI; Zoom reports the case as `access_denied`. A request for a scope that has not been approved for the app produces `invalid_scope`, and the app's scopes should then be checked in Marketplace. An incorrect client ID or client secret produces `invalid_client` and calls for verifying the credentials. The Zoom plugin in Anthropic's knowledge-work-plugins repository tabulates these errors in its authentication-flows guide.